**Testing one effort level from Terraform**

A Terraform configuration that needs to know if a model allows one specific effort (`reasoning_effort`) level reads the Boolean nested inside that level. In the Anthropic Terraform provider (`anthropics/anthropic`), the `anthropic_models` data source makes each level an object with its own read-only `supported` attribute, separate from the `supported` flag on the `effort` object itself. Checking the `max` or `xhigh` level therefore uses these paths:

```
items.capabilities.effort.max.supported
items.capabilities.effort.xhigh.supported
```